**Remote policy when you bill through a cloud**

An insurance firm's platform architect, Viktor, deployed Claude Code through Amazon Bedrock. He likes the idea of changing policy centrally and having laptops pick it up, but delivery through the claude.ai admin console requires a Claude for Teams or Enterprise plan.

Deployments on Amazon Bedrock, Google Cloud's Agent Platform, or Microsoft Foundry have another route to the same remote delivery: running a self-hosted Claude apps gateway. It delivers server-managed settings, the remotely fetched organization policy, for gateway sign-ins. Claude Code fetches those settings at startup and refreshes them hourly during the session.

If Viktor would rather not host a gateway, he can use a file-based mechanism (`managed-settings.json` on each machine) or an OS-level one instead: the `com.anthropic.claudecode` plist on macOS or `HKLM\SOFTWARE\Policies\ClaudeCode` on Windows.